One managed policy on a Claude apps gateway can differ from the `pricing` rates that servers on Claude Code v2.1.268 or newer put into policies. To give the policy's developers separate rates, define a `multiplier` or `overrides` for that policy, which the gateway preserves intact without mixing in its own rates. To keep those developers' figures at list price, supply `{}`. Both choices are values of `modelPricing` in the policy's `cli` block of `gateway.yaml`, the opt-out looking like this:

```yaml
cli:
  modelPricing: {}
```